"Which library do we pull in, and is it stable?" asks the product manager of a wine-cellar inventory app for iOS and macOS. The team wants installed copies to get tasting notes from Claude without carrying a secret key.

The feature they are after is App Attest, which authenticates iOS and macOS apps that call the Claude API straight from the device. Apps use it through the Claude for Foundation Models Swift package, hosted at github.com/anthropics/ClaudeForFoundationModels.

On stability, the answer is that the package is in beta. It requires the OS 27 betas, so the team needs those to build on it. Its APIs might also change while the beta lasts, which means that the Swift code written against it today could need revising.